**Adding Claude when Slack limits invitations**

Slack workspaces and channels sometimes restrict who may add people, which blocks a Claude Tag user from inviting Claude by command. A colleague with the right to add people can add Claude for you. You can also use the menu: from **Channel details**, go to **Agents & apps**, choose **Add**, then **Claude**. Some Slack versions label that area **Integrations**. You'll know this restriction applies when `/invite @Claude` comes back with "You don't have permission to invite people to this channel".